An airline's crew-rostering agents depend on two internal services for model-proxy access: one signs assertions and the other issues OAuth tokens. Both use certificates from the airline's private certificate authorities, and the engineer needs the agents' server to trust them.

A self-hosted Claude Managed Agents server with `inference.provider: gateway` and `inference.credentials.supplier: oauth_exchange` has a separate setting for each service. `inference.credentials.assertion.auth.ca_file` covers the assertion callback, the HTTP service that returns a signed assertion. `inference.credentials.exchange.ca_file` covers the token endpoint. Each takes the path of a PEM file with the certificate authorities to trust, and neither has a default.

```yaml
inference:
  credentials:
    assertion:
      auth:
        ca_file: /etc/cma/callback-ca.pem
    exchange:
      ca_file: /etc/cma/token-ca.pem
```

The nesting differs: the callback's key sits under `auth`, while the token endpoint's sits directly under `exchange`.